A public library's reading-list bot places holds by letting Claude Opus 5.6 call tools. The first draft of its streaming loop ran any tool call found in a response and had no clear rule for finishing.

A manual loop on the Python SDK's `client.messages.stream(...)` ends normally in three cases: the `stop_reason` is `end_turn`, the response has no `tool_use` blocks (a text-only answer), or the `stop_reason` is `refusal`.

```python
tool_uses = [b for b in response.content if b.type == "tool_use"]
if response.stop_reason in ("end_turn", "refusal") or not tool_uses:
    break
```

The refusal case is why "run whatever is there" is unsafe. A refusal can cut a `tool_use` block off in the middle of its input and leave it in the response. That block must never run, and breaking here keeps it from reaching the hold-placing code. Handle `pause_turn` before this test.